During integration testing, a developer of a log-analysis assistant calls the Claude API to generate a Verification Portal link for a customer and gets `404` back. The error handler prints "customer not found," and the developer isn't sure that is true.

For `POST /v1/user_profiles/{id}/action_urls`, the endpoint that creates an enrollment link for an end customer's user profile, a `404` has two possible causes. One is that the user profile ID in the path can't be found. The other is that enrollment link creation hasn't been enabled for the developer's organization. The status code is identical, so it does not distinguish them.

Start with the ID: confirm that the value, for example `uprof_011CZkZCu8hGbp5mYRQgUmz9`, belongs to an existing profile. If the ID is correct, the `404` points to the feature not being enabled. The error handler's wording should allow for both cases.